The initiating-coverage skill, which creates equity research initiation reports and sits in Anthropic's financial-services GitHub repository, stores the detailed instructions for its five tasks in separate reference files so that the skill itself stays lean. Each task has one main file, covering company research, financial modeling, valuation methodology, chart generation and report writing:

```
references/task1-company-research.md
references/task2-financial-modeling.md
references/task3-valuation.md
references/task4-chart-generation.md
references/task5-report-assembly.md
```